**Which event marks the end of a Claude stream?**

*I close my reader at the first `message_delta`, thinking that's the wrap-up. Correct?*

Not quite: the last event in the flow is `message_stop`, and a stream can contain more than one `message_delta`. A Messages API stream goes through four stages:

1. `message_start` opens it with a `Message` object whose `content` is empty.
2. A series of content blocks delivers the content itself.
3. One or more `message_delta` events report top-level changes to the final `Message` object.
4. A final `message_stop` event closes the flow.

Stopping at the first `message_delta` could make you miss later top-level changes. Streams might also include any number of `ping` events along the way.